A data steward wants to know which operations a Claude plugin offers for browsing and looking up metrics, tables and synonyms. The plugin is WisdomAI, listed in the Claude marketplace for answers from governed enterprise data. Its listed tools include seven domain listing tools:

```
list_domains_v2
list_domain_entities
list_domain_knowledge
list_domain_metrics
list_domain_relationships
list_domain_synonym_sets
list_domain_tables
```

They also include these five retrieval tools:

```
get_domain_entity
get_domain_knowledge
get_domain_metric
get_domain_synonym_set
get_domain_table_descriptions
```

Comparing the groups, he sees that entities, knowledge, metrics and synonym sets each appear under both a `list_` name and a `get_` name. Tables appear as `list_domain_tables` and `get_domain_table_descriptions`, and the tool name for domains themselves carries a `_v2` suffix.